**The four things `customer-bucket-setup-gcs.tf` builds**

`customer-bucket-setup-gcs.tf` is a Terraform file that the Claude Console supplies for customer-owned storage, a feature of Enterprise Frontier Safeguards (EFS, in beta) that keeps a workspace's Sealed Safety Data in your own cloud account. Applied on Google Cloud, it creates the storage bucket, a Cloud KMS key at the `HSM` protection level that encrypts the bucket, custom roles, and grants to Anthropic's accounts. Beyond those four items, it prepares the bucket to hold Transcripts and Safety Cases.